**`401` on a resource URL from a Zoom MCP recording call**

A `401` response from a resource URL that a Zoom MCP recording call returned is covered in the recording and transcript failures table of the partner-built Zoom plugin's error reference. The likely cause it gives is that the bearer token was left off the follow-up fetch of that URL. The fix is to include the same bearer token on the direct request.